**Bad token string or token that can't be used here?**

The Claude API can turn down a resumption token for two kinds of reasons, each with a 400 code in the Resumable Messages beta on Claude Platform. A malformed token, or one that Anthropic didn't issue, is remedied by sending the token with no alterations; that is `resumption_token_invalid`. An expired token, an out-of-scope request, or a token that the API can't use belongs to the other kind. Resend from within the scope when scope caused it, and otherwise carry on without a token; that is `resumption_token_unusable`.